**Testing a valid assertion with and without `resource`**

A developer who has only tested requests that include `resource` hasn't finished checking successful sign-ins for a Claude connector. The right user has to be signed in when `resource` is sent and also when it is left out, provided the identity assertion (a signed JWT that Claude sends to the authorization server) comes from an issuer registered for the customer's workspace. Both variants belong to the pre-launch cases for Enterprise Managed Auth, the auto-connect feature available on Claude Team and Enterprise plans.